What should the chat card show? A developer on a board-game rules helper wants each investigation request from Anthropic summarized in the team channel and needs to know which fields exist on arrival.

In Enterprise Frontier Safeguards (beta), the request is a Safety Case file at `review-cases/<id>.json` in the Case bucket (Amazon S3 path). A new one has this shape, with values shortened:

```json
{
  "schema_version": 1,
  "id": "rvc_...",
  "status": { "type": "open" },
  "created_at": "2026-11-23T18:42:07Z",
  "updated_at": "2026-11-23T18:42:07Z",
  "workspace_id": "wrkspc_...",
  "policy_categories": ["cyber"],
  "enforcement_action": null,
  "transcripts": [
    { "item_id": "msg_...", "object_key": "transcripts/flagged/..." }
  ],
  "derived_data_object_keys": []
}
```

The card can display `id`, `created_at`, `policy_categories` and the number of `transcripts` entries. It should have no mandatory line for why the case closed, because `status.reason` appears only in a closed file. The formatter also has to tolerate extra keys, since a later `schema_version` can add fields.